The hook-development, agent-development and plugin-settings skills are cited by the skill-development skill in Anthropic's plugin-dev plugin for Claude Code as examples of progressive disclosure and strong triggering. Hook-development triggers on "create a hook" and "add a PreToolUse hook", with a 1,651-word SKILL.md, 3 references/ files, 3 examples/ of working hooks and 3 scripts/ utilities. Agent-development triggers on "create an agent" and "agent frontmatter"; it has a 1,438-word SKILL.md, complete agent examples, and references including the AI generation prompt from Claude Code. Plugin-settings triggers on "plugin settings", ".local.md files" and "YAML frontmatter", with working parsing scripts and references showing real implementations (multi-agent-swarm, ralph-loop).